The quarterly estimate example in tax-season-organizer, a skill of Anthropic's Small Business plugin, computes self-employment (SE) tax in two multiplications. Annualized net profit times 92.35% gives the SE base, and the SE base times 15.3% gives the tax. With USD 142,000 in annualized profit, the base is USD 131,137 and the SE tax is USD 20,064. The example applies the full 15.3% rate because the Social Security cap, given as USD 176,100 in its 2025 scenario, is not hit.